Claude Opus 4.8 matched Claude Opus 4.7 in its set of tools and platform features when it was released on May 28, 2026. Two specific behaviors carried over as well. High-resolution image input was supported up to 2,576 pixels on the long edge. The sampling parameters `temperature`, `top_p`, and `top_k` were restricted: setting any one of them to a non-default value returned a 400 error on Claude Opus 4.8, as it did on Claude Opus 4.7.